# Claude for Word: what the add-in does

Claude for Word is an add-in for Microsoft Word that brings Claude into the document workflow. It is generally available to Pro, Max, Team, and Enterprise plans. Much of its work falls into three activities: reading a document, writing in it, and putting changes up for review.

## Reading

A user can ask questions about the open document, and each answer comes with clickable section citations. Selecting a citation goes to the section that the answer refers to, so the reader can check the claim against the text. The add-in also offers semantic navigation, which finds every provision touching a theme. This goes beyond keyword search, which depends on matching the words typed.

## Writing

Two capabilities put text into the document. The first is editing a selection: the user selects a passage and says what to change, and Claude for Word makes the edit while preserving the surrounding styles, numbering, and formatting. The second is template filling, in which Claude drafts content that inherits the heading and paragraph styles of the document.

## Reviewing

Tracked changes mode governs how edits arrive. With the mode on, every edit from Claude lands as a revision, and the user accepts or rejects each revision in Word's native review pane. The review therefore takes place in the tool that Word already provides for revisions.

| Need | Claude for Word capability |
|---|---|
| Learn what a clause says and where it is | Questions with clickable section citations |
| Collect all provisions on one theme | Semantic navigation |
| Rewrite a passage and keep its formatting | Editing selected text |
| Draft inside an existing layout | Template filling |
| Approve edits one at a time | Tracked changes mode |